**I teach a lot of multilingual kids. I assumed the lesson plan skill would add Spanish translations by default, since that's common. Is that how it works?**

That assumption is mistaken. The `k12-lesson-plan-creation` skill in anthropics/k12-teacher-skills instructs Claude to say "home language" in its documents and not to name a specific language. Translations are printed only into a language the teacher has named. A teacher who has not mentioned any language gets wording such as a prompt to talk in a home language, with no translated text on the page. For Spanish, or any other language, to appear in print, the teacher has to name it first.